A credential field limit in the Claude Tag API (beta, Claude Enterprise organizations only) is a bound on one value in a request, such as 255 characters for `display_name`. Breaking one returns `400` and no error code. Two other `400` responses for Claude Tag Bundle credentials do carry a code: `credential_limit_exceeded` when you add to a Bundle that already has 100 credentials, and `credential_read_only` when you update or delete a read-only credential.